For its test fixtures, Anthropic's On-Call Kit (`anthropics/oncall-kit`), a reference implementation that puts Claude in a team's incident channel, carries a corpus of made-up incident threads. One of them follows a GPU driver and toolkit mismatch in chat form: an alert bot fires, an engineer identifies the cause, applies a fix by pinning the driver version, and closes the incident with the remark "first time we've seen a driver/toolkit mismatch; not sure if pattern or fluke." The events are not real, and the title carries the label "FICTIONAL — test fixture". That thread, dated 2026-06-18, is INC-2027, stored at `test-fixtures/corpus/threads/INC-2027.md`.